A new Mac arrived for the developer of a knitting-pattern marketplace, and she is restoring her tools from a list of `brew install` lines. She wants terminal access to the Claude API to be one more line on that list, and she wants a quick way to confirm that it worked.

Anthropic publishes `ant`, the Claude API's command-line tool, through its own Homebrew tap for macOS. The package name includes the tap:

```bash
brew install anthropics/tap/ant
```

To confirm the installation, she runs:

```bash
ant --version
```

The Homebrew route is the macOS option; the curl install script covers macOS, Linux and WSL, and `go install` builds from source. Installing does not sign her in. The next step is `ant auth login`, which opens a browser-based OAuth flow against the Claude Console.